**What does the restart request look like after a thread compacts?**

*Q: I have a non-null summary block from my Claude message thread. What exactly do I send next?*

Send a create request with `system`, `tools` if you use them, the threshold compaction edit, and the same beta headers, `message-threads-2026-08-12` and `compact-2026-01-12`. The first message is an `assistant` message containing only the `compaction` block. Omit that response's other blocks and all earlier messages.

```json
{
  "model": "claude-opus-5-6",
  "max_tokens": 16000,
  "system": "You are a support agent for Acme. Keep replies short.",
  "thread": { "type": "create" },
  "context_management": {
    "edits": [{ "type": "compact_20260112", "pause_after_compaction": true }]
  },
  "messages": [
    {
      "role": "assistant",
      "content": [
        {
          "type": "compaction",
          "content": "Summary of the conversation: the user asked about a late order."
        }
      ]
    }
  ]
}
```

This works on the Claude API, Claude Platform on AWS, and Claude in Microsoft Foundry.